# Briefing: the SurveyMonkey plugin for Claude

SurveyMonkey is listed in the Claude marketplace at claude.com/marketplace/plugins/surveymonkey, where its one-line summary reads "Design surveys, collect responses, and analyze results." The longer description on the listing says that users can build surveys, analyze responses and uncover trends in SurveyMonkey directly from Claude. It adds the claim that feedback can be turned into clear next steps without the user leaving their workflow. The page carries an "Add to Claude" link.

The listing names the plugin's tools, meaning the individual operations that it makes available in Claude. There are 20 of them, given in this order:

```
add_page
add_question
create_survey
create_weblink_collector
delete_question
edit_question
generate_survey_plan
get_page
get_pages
get_question
get_question_types
get_questions
get_response_count
get_responses
get_server_info
get_survey
reorder_questions
search_surveys
update_survey
get_response_summary
```

Seven of these tools serve to look up surveys and what they contain. At the level of whole surveys, the plugin has `search_surveys` and `get_survey`. Pages and questions each have a singular and a plural tool: `get_page` sits beside `get_pages`, and `get_question` beside `get_questions`. The seventh lookup tool is `get_question_types`. One further entry, `get_server_info`, is named for the server and not for a survey, page, question or response. The other twelve tools deal with building and editing surveys or with collecting and analyzing responses.